The computer toolset in Claude's Python and TypeScript SDKs is a beta class for working with `computer_toolset_20260801`, the toolset version of the computer use tool that lets Claude control a desktop. You have two starting points: take a driver that a partner supplies, or write a driver yourself in either language. The SDK then runs the loop and also runs the approval callback that you pass to it.